**Writing an onboarding note for my team: what's the sequence an SDK helper goes through before a structured outputs schema reaches Claude?**

Structured outputs is the Claude feature that returns JSON matching a schema. For a schema with unsupported features, most Claude SDK helpers work in this order:

1. Unsupported constraints, such as `minimum` or `maxLength`, are taken out.
2. Each removed constraint is written into its field's description.
3. Every object gets `additionalProperties: false`.
4. String formats are cut down to the supported list.
5. The response is checked against your original schema with all its constraints.

Put two caveats in your note. Step 5 happens only if the helper validates responses, and the Java SDK doesn't transform schemas at all.